**Sandbox visibility additions in Claude Code 2.1.359**

The transcript view in Claude Code on Linux gained a list of the requests that the sandbox blocked in version 2.1.359, released on January 5, 2027. That release also added a sandbox warning about symlinks (symbolic links). The warning covers the case where you allowed sandboxed commands to write to a folder, but they can't write there because the folder is reached through a symlink. The release notes listed the blocked-request list for Linux.